# Worked example: the life of one MCP notification stream

An editor acts as a Model Context Protocol (MCP) client on specification version 2026-07-28. It wants to refresh its tool menu and to reload a configuration file when either changes.

**Opening.** The editor sends `subscriptions/listen` with the ID `"listen-1"`. The request's params must contain two things: `_meta`, of type `RequestMetaObject`, and `notifications`, of type `SubscriptionFilter`, which states what the editor opts in to. Its filter is:

```json
"notifications": {
  "toolsListChanged": true,
  "resourceSubscriptions": ["file:///project/config.json"]
}
```

**Listening.** With `toolsListChanged` true, the editor receives `notifications/tools/list_changed`, and the URI in the array subscribes it to updates for that one file. Had it set `promptsListChanged` to true, it would also get `notifications/prompts/list_changed`, and `resourcesListChanged` would have brought `notifications/resources/list_changed`. No result for `"listen-1"` arrives during this period, because the stream is long-lived.

**Ending, case A.** The server shuts down and tears the subscription down gracefully. It now answers the original request with a `SubscriptionsListenResultResponse`, a successful JSON-RPC response:

```json
{
  "jsonrpc": "2.0",
  "id": "listen-1",
  "result": {
    "resultType": "complete",
    "_meta": { "io.modelcontextprotocol/subscriptionId": "listen-1" }
  }
}
```

**Ending, case B.** The transport closes abruptly. No response is carried in this case, and the editor never sees a `SubscriptionsListenResult` for `"listen-1"`. The editor's cleanup therefore has to cover both endings, since only the graceful one is signalled by a result.